A fresh bucket name plus a separate key and roles clears the "Another organization's External Storage" failure in Enterprise Frontier Safeguards (beta) on Amazon S3. Use it when retesting didn't help, when the AWS account was never used by another organization, or when a workspace save shows that check alone under **Sealed Safety Data storage**. If the replacement hits the same **Test setup** failure, report it to your Anthropic account team. Resuming through **Finish setup** would retain the old account and name, so begin again with **Connect storage** in the Claude Console.